To add a local browser page for exchanging test messages with Claude Code, a developer first runs `claude` to open a session. Inside that session, this command pulls the plugin from the `claude-plugins-official` marketplace:

```
/plugin install fakechat@claude-plugins-official
```

The plugin it installs is fakechat. Because `/plugin install` is a Claude Code command, it is typed in the running session. Setup continues afterward with a relaunch that uses the channel flag.